**Is Claude Tag a different, lighter model from Claude Code? And does it run on my laptop when I tag it?**

Claude Tag, Anthropic's hosted Slack app, runs the same engine as Claude Code, so it isn't a cut-down version. What differs from terminal use is where the work happens. When you tag `@Claude` in Slack with a task, a session starts in a sandbox that your organization configures. Nothing runs on your own machine. That sandbox is the same infrastructure that runs Claude Code on the web, so if you have used web sessions, you have already seen the kind of environment a Claude Tag session works in.